**Q: What's the "pedagogy dial" in legal-clinic, and what happens if I skip it?**

The pedagogy dial sets how much of the work the skills in Anthropic's legal-clinic plugin do, compared with the students. The cold-start interview calls it "the most important setting" and offers three options: Guide, Assist and Teach. The answer is written to the practice profile, the clinic's saved configuration, in this form:

```
pedagogy_default: assist | guide | teach
```

If the supervisor doesn't pick, the value defaults to `guide`. The interview only asks for a clinic-wide default, and you can later set the dial per document type with `/legal-clinic:build-guide`.